**A compaction block or summary that holds text to delete**

A compaction block, the summary that the Claude API writes with on-demand compaction, can contain a secret or personal data repeated from earlier messages. When that text must be deleted, delete the block and start from a summary of your own. Take the text out of the original message and out of every other message or summary that repeats it. On models with preserved thinking, such as Claude Opus 5.6, safety and privacy rank above keeping thinking valid, and thinking blocks after the text's first appearance are deleted too.